**Voyage embeddings and the dot product**

Voyage embeddings, the Voyage AI embeddings used in the Claude Cookbook guide "Retrieval augmented generation" (July 2, 2024), are normalized to length 1, according to that guide's evaluation set. Because of this normalization, the similarity between two Voyage embeddings can be computed with a dot product, and the result is equivalent to cosine similarity.